**My notes say "MCP Agents WG," but a colleague calls it an Interest Group. Which of us is right?**

Your colleague has the current name, though your notes were accurate for a time. The Model Context Protocol (MCP) agents group received its initial charter on 2026-08-04 as the Agents WG, a Working Group. On 2026-10-16 it was converted to an Interest Group, and its Tasks scope moved to the Tasks and Events WG on the same date. It is now the Agents Interest Group. The `wg` suffix still appears in its Discord channel, `#agents-wg`, and in its repository, `modelcontextprotocol/agents-wg`.